**Can I take shell access away from a Claude Managed Agents agent but leave the file tools working?**

Yes. The prebuilt tools in `agent_toolset_20260401` (file operations, bash, web search and more) can be switched on together or configured one at a time with `enabled: true/false`. This example enables everything by default, then turns off `bash` and both web tools:

```json
{
  "type": "agent_toolset_20260401",
  "default_config": { "enabled": true },
  "configs": [
    { "name": "bash", "enabled": false },
    { "name": "web_fetch", "enabled": false },
    { "name": "web_search", "enabled": false }
  ]
}
```

The web tools offer finer control than on or off. If you later enable `web_fetch` or `web_search`, you can restrict it with `allowed_domains` or `blocked_domains`.